Each time a translator uploads a subtitle file, a film-festival tool should put its already-configured assistant to work. The developer has saved the IDs from setup and is searching the client for the method that begins a run.

The method creates a session, and it belongs to Claude Managed Agents, which the Anthropic Rust SDK exposes under `client.beta()`. Methods there add their beta header themselves. The call is async and takes a `SessionCreateParams` that names an existing agent ID and an existing environment ID:

```rust
use anthropic::types::beta::sessions::SessionCreateParams;

let params = SessionCreateParams::builder()
    .agent(&agent_id)
    .environment_id(&environment_id)
    .build();
let session = client.beta().sessions().create(params).await?;
```

Agents are persistent, so the same stored `agent_id` serves every upload. Among the SDK's cloud platform clients, only `platforms::aws` and `platforms::google_cloud` have these methods.